Hannah leads a small engineering team that maintains three Flutter apps with built-in video for a chain of language schools. Setup steps copied from the documentation do not always match the package her developers have installed, and she wants a policy that stops the surprises.

The Zoom plugin, a partner-built Claude plugin in Anthropic's knowledge-work-plugins repository, addresses this in its Video SDK Flutter troubleshooting notes. According to those notes, some Zoom docs mention package versions and setup patterns that may lag current wrappers. They also describe the API reference as very large and highly version-sensitive, naming helpers, enums and errors.

The recommended action has two parts: pin tested versions and maintain an internal compatibility matrix. Hannah's team fixes each app to a package version it has actually tested. The team also keeps its own table recording which versions it has confirmed work for each app.